**Two quick ones on Claude's thinking titles beta. Does my history serializer need a new block type, and does finance need a new cost assumption?**

No new block type. When you stream a Claude Messages API request with `thinking.display` set to `"titles"` and the `thinking-display-titles-2026-12-01` beta, the short status lines sit in a `thinking` block that behaves like any other. Return it to the API unchanged, following the same rules you already apply when sending thinking blocks back.

On cost, finance should assume the whole of Claude's thinking. The request is billed for the full thinking tokens, not for the few words of title text your users see.